**Checking messages between agent sessions in auto mode**

In Claude Code's auto mode, a message bound for another agent session passes through the permission classifier first and is dispatched only after that evaluation. This safety improvement shipped on August 4, 2026, in version 2.1.222. It applies to messages that a session sends with `SendMessage`.